# Code review: credentials on a self-hosted Managed Agents worker host

A teammate submitted this startup script for an `ant` environment worker, the process that serves a `self_hosted` environment in Claude Managed Agents (beta) on the Claude API:

```bash
export ANTHROPIC_API_KEY="..."
export ANTHROPIC_ENVIRONMENT_ID="env_..."
ant beta:worker poll
```

**Blocking: remove the Claude API key.** The worker claims queued sessions, downloads the agent's skills and the session's memory stores, and executes locally each tool call that Claude requests before posting the result back. Those tool calls could read an API key left on this host. The key belongs on your own machine, where the `ant` CLI or an SDK uses it to create sessions and read queue stats.

**Blocking: add the environment key.** The worker authenticates to its queue with an environment key. Get it in the Claude Console by opening the environment and clicking **Generate environment key**. There is no other way to generate one, even if the environment came from an API call.

**Suggestion: set the working directory.** With no `--workdir`, the worker uses whichever directory it was launched from. This is a Linux host, so use `/workspace`, matching where Anthropic's cloud sandboxes keep skills and repositories.

The revised script:

```bash
export ANTHROPIC_ENVIRONMENT_KEY="sk-ant-oat01-..."
export ANTHROPIC_ENVIRONMENT_ID="env_..."
sudo mkdir -p /workspace && sudo chown "$USER" /workspace
ant beta:worker poll --workdir /workspace
```

It polls until stopped. To check the connection, run this Python on your own machine, with `ANTHROPIC_API_KEY` holding the Claude API key rather than the environment key, and `environment_id` set to the environment's ID:

```python
client = anthropic.Anthropic()

stats = client.beta.environments.work.stats(environment_id)
print(f"workers_polling={stats.workers_polling}")
```

A value of 1 or more means that a worker is connected.